**Q: This is driving me a little crazy. I use a Claude Code mod whose pane takes up the whole terminal, and when a question pops up over it, my keypresses seem to do nothing for a moment. Is it a bug?**

It's built-in behavior. When a mod's pane fills the terminal, a prompt that asks you a question over it ignores most keys until you pause typing. Screen reader mode is the exception, and there the wait doesn't apply.

To turn off the wait, set the environment variable `CLAUDE_CODE_DISABLE_EARLY_KEY_GUARD` to `1`:

```bash
export CLAUDE_CODE_DISABLE_EARLY_KEY_GUARD=1
claude
```

The variable requires Claude Code v2.1.334 or later. It is ignored in project and local settings, so placing it in either of those won't change anything.